**Which `aud` value does Anthropic expect in an Okta access token, and where does it get set?**

Anthropic expects `https://api.anthropic.com`. In Workload Identity Federation with Okta, Anthropic validates the token's `aud` (audience) claim against this fixed value, so it is not a name that you choose.

The setting lives on the Okta custom authorization server. Set that server's audience to `https://api.anthropic.com`, and the access tokens it issues will carry the matching claim. The same string appears in the `match` block of Anthropic's example federation rule for the Claude API:

```json
"match": {
  "subject_prefix": "0oa1b2c3d4e5f6g7h8i9",
  "audience": "https://api.anthropic.com"
}
```